Researchers may want to stop re-explaining their projects to Claude, keep up with new papers, and judge whether a newly released model handles their work better. Each wish has a matching build: a workspace in which Claude already knows the research, an agent that delivers a weekly report on new papers in the field, and a benchmark of five tasks. All three are projects that learners make in Claude Academy's beta course AI Fluency for Scientists.